Hana leaves Claude Code working on her desktop and keeps an eye on it from her phone while she moves around the lab. Before stepping out, she wants to split the conversation to test a second analysis method, but she fears the phone will stay stuck on the old conversation and go silent.

Her phone is linked through Remote Control, the connection that lets a phone or browser follow a Claude Code session. Running `/branch` does not break it. The command copies the conversation and switches the running process to the copy, and the Remote Control connection remains up. A connected phone or browser moves into the branch with her and continues to get new messages there.

So Hana can type this at her desk and leave without reconnecting anything:

```text
/branch second-method
```

The original session stays unchanged on disk, available through `/resume`.